Before quoting a study in her staff newsletter, a school librarian named Inés always asks where the respondents came from and whether they were paid. She had those questions about Anthropic's September 2026 report "How people check Claude's work", which looks at discernment, meaning the accuracy and relevance of AI outputs.

Recruitment ran through Claude Academy. Everyone who registered for an AI Fluency course during the fielding window received a note in the registration email offering an optional research conversation. Participation was uncompensated, and it was separate from course enrollment.

Inés should therefore describe the participants as unpaid volunteers drawn from AI Fluency registrants. The report itself cautions that these registrants are self-selected and motivated, that their practices likely sit above a general-population baseline, and that it makes no prevalence claims about AI users broadly.